After a refusal, nothing in the API's reply is hidden from you. Suppose a TypeScript program tries to attach an Amazon S3 bucket through the Admin API for Enterprise Frontier Safeguards (EFS, beta) customer-owned storage, and the API refuses. The TypeScript SDK call fails, and the error's text contains the complete response body, as it does in the other Anthropic SDKs. Had you used the `ant` CLI, that entire body would be printed instead. In either place, search for `error.details.error_code`.